**Pass criteria for the MCP tunnel connection check on Helm**

The connection check for a Claude Enterprise MCP tunnel on Helm examines the gateway pods and the logs of their `tunnel-client` containers. It passes under three conditions:

* Each gateway pod shows `2/2` under `READY`.
* The `relay authenticated` lines, which show that Anthropic accepted the connect token, list your route names.
* No `at capacity` line appears.

Gateway pods carry the label `app.kubernetes.io/component=gateway`.